**Q: Our organization set a default design system in Claude. I'm on a small team exploring a different look. Am I stuck with the company default whenever I use Claude Design?**

You aren't locked in. A design system keeps colors, type and components in one place in Claude, and once your organization has set a default, Claude uses it for any Claude Design design your team starts. Each teammate still has two ways around it: set their own default design system instead, or turn the organization's default off for themselves.

For your exploration, choose your own default if you have another design system you want Claude to use. Without your product's components, Claude draws its own version that only looks similar.